**What Remove does to imported memory**

**Remove**, under **Import history** in **Settings > Import & export**, undoes a claude.ai import in Claude Desktop on third-party (3P) and can't itself be undone. Imported memory outside projects stays afterward until the user deletes the notes. In version 20.24353.0 or later, **Remove** deletes a project's notes together with the project. On an earlier version, anyone who wants a project's notes gone should delete them before removing the import, because the app no longer shows them afterward.